**Q: I assumed the Rust client from the MCP "Build an MCP client" tutorial would spot the `.py` extension and launch Python for me, so I ran `cargo run -- ./server/weather.py`. Isn't the script path enough?**

No. What you put after `cargo run --` has to be a complete command for starting the Model Context Protocol (MCP) server, and a Python script is not necessarily executable by itself. Interpreted server scripts need their runtime in front of the path:

```bash
# Correct
cargo run -- python ./server/weather.py
cargo run -- node ./server/build/index.js

# Incorrect: a Python script is not necessarily executable by itself
cargo run -- ./server/weather.py
```

If the command can't be found even with the runtime included, give its absolute path or verify that it is available in your `PATH`.